A 400 error from creating a Claude Managed Agents session on Amazon Bedrock (`POST /anthropic/v1/sessions`) can come from a mismatch between the session's sandbox resources and its agent's tools. Memory stores carry no such condition, but every other resource type, such as `s3_mount` or `s3_object`, is accepted only when the agent can use one particular tool. The tool the agent must have enabled is `read`.